The employment-legal plugin in Anthropic's claude-for-legal repository offers three ways to change its configuration after setup. For a quick change, the user edits the config file, `~/.claude/plugins/config/claude-for-legal/employment-legal/CLAUDE.md`, directly. The other two routes rerun the setup skill with a flag:

```
/employment-legal:cold-start-interview --redo
/employment-legal:cold-start-interview --check-integrations
```

The first command repeats the full setup interview. The second re-checks which integrations are connected, without running the interview.